**Q: When did Anthropic's console get views for usage and cost, and where did rate limits show up? I thought they were under Plans and Billing.**

According to the evaluation answers in the Claude Cookbook guide "Retrieval augmented generation" (July 2, 2024), the Usage, Cost and Rate Limits tabs were released on June 27, 2024. Together they showed API usage, billing details and rate limits. Rate limits were viewed in the Rate Limits tab of the Developer Console. The "Plans and Billing section" was the wrong location: in the guide's recorded run, the judge model, Claude 3.5 Sonnet, marked an answer naming that section as incorrect because it contradicted the reference.